**Q: Free vs. paid individual Claude plans: which features unlock on upgrade?**

Pro, Max and Ultra, Claude's three paid individual plans, all add the same set of features that the Free plan lacks:

- Handing off and scheduling tasks
- Claude Data
- Claude Code
- Claude Duet, whose availability depends on your billing country
- Claude for Google Workspace (beta)
- Claude for Microsoft 365
- Claude for Microsoft Outlook
- Claude in Chrome
- Claude Science
- Research

Each of these is marked "Yes" on Pro, Max and Ultra and "No" on Free on Claude's pricing page, so Pro is already enough to get all ten.